Insights become credible and memorable when they come with participants' own words, which is the reason given for including raw quotes in a research synthesis. Two other practices are recommended alongside it: keeping observations apart from interpretations, and putting numbers on findings where possible. Together these make up the three tips of the research-synthesis skill, which Anthropic publishes in the Design plugin of anthropics/knowledge-work-plugins.